The currency and locale rule in Anthropic's Small Business plugin sets one date format for prose and another for filenames. Dates in prose follow the convention of the owner's country, which gives "14 March" for most of the world and "March 14" for the US. Dates in filenames do not vary by country: they stay in the ISO form `YYYY-MM-DD` everywhere.